**Project or workspace: which one actually isolates agents on Google Cloud?**

The project. With Claude Managed Agents (beta) on Claude Models on Google Cloud (Anthropic managed), Google Cloud IAM controls access, and a role applies to all workspaces within a Google Cloud project. Two workspaces in one project are therefore not separated by IAM.

Draw the line between trust levels at the project, and do it for both kinds of resource: the workloads and the vaults that store their credentials. As an example, a demo agent that strangers can chat with goes in one project with its own vault. An internal agent that deploys code, along with the vault holding its keys, goes in a different project.